**Q: Claude says "Check which account you're signed in to" after SSO, and Claude Code throws an email error at login. Related?**

They can be. Each is a symptom of an email mismatch between single sign-on (SSO) and SCIM provisioning in Microsoft Entra ID, which affects Claude Enterprise plans and Console organizations that use SCIM. The "Check which account you're signed in to" message appears when the SSO callback shows an email different from the one the person typed at login. In the Claude Code CLI, the problem shows up as an email mismatch error during the authentication flow. A person may hit one or several symptoms. Compare the Entra attribute SCIM uses for email with the one behind the SSO email claim.